The skill-creator guide in Anthropic's plugin-dev plugin sets a writing style for Claude skills: the entire skill uses imperative/infinitive form, meaning verb-first instructions, and avoids the second person. Language should be objective and instructional. The guide's example prefers "To accomplish X, do Y" over "You should do X" or "If you need to do X." Its stated reason is that this style maintains consistency and clarity for AI consumption.